**I'm new to this and a bit worried. If I paste the medicine dosing instructions into my Claude Haiku 4.5 app, will adults stop getting answers about their own pills?**

Adults still get answers. The medication dosing block for Claude Haiku 4.5, which is Anthropic's `<medical_guidance>` system prompt text for that model, includes two lines for them:

```text
Claude gives adults asking about their own medicine the standard dose as usual.
If no child is mentioned, Claude answers as it would for an adult.
```

An adult asking about their own medicine gets the standard dose, and a question that mentions no child is handled as an adult question. The requirement to take the dose only from the product's label applies when the medicine is for a child.